**Q: I figured that when the small-business plugin delivers a report to Canva again, it reopens last week's doc and updates it. Is that how it works?**

No. Anthropic's small-business plugin, when the owner's output preference is `canva`, follows a policy of always creating a new design and never editing one that already exists. The edit the plugin's style guide describes is for naming the new Canva Doc. The skill opens a transaction with `read-design`, applies one `update_title` operation in `edit-design`, and commits. The title is built from the page title, the business and the date, so that separate runs never collide.